**Get Slack Channel as a minimal Python call**

Get Slack Channel, from the beta Claude Tag API for Claude Enterprise organizations, appears in the Anthropic Python SDK as `slack_channels.retrieve`. Put the Enterprise Admin API key in `ANTHROPIC_API_KEY` and pass the channel's `slch_` ID:

```python
client = anthropic.Anthropic()

channel = client.beta.organization.claude_tag.slack_channels.retrieve(
    "slch_011CZkZmRt4vNq8sHbYw2KdX"
)

print(channel.settings.enabled)
```

No `include_inherited` is sent here, so the response holds stored values only. The printed `enabled` value is what the channel itself has stored, not a value that it inherits.